A search form in a construction firm's admin tool lets a manager tick several kinds of Claude event at once. The developer currently sends one request per ticked box and merges the answers by hand.

One call to the Compliance API Activity Feed can carry all the choices. Its repeatable filters use array-bracket query syntax: the parameter name ends in `[]` and is repeated once for every value. That holds for `activity_types[]`, `actor_ids[]`, and `organization_ids[]`. With "file uploaded" and "chat created" ticked and a start date set, the request is:

```bash
curl --fail-with-body -sS -G \
  "https://api.anthropic.com/v1/compliance/activities" \
  --data-urlencode "activity_types[]=claude_file_uploaded" \
  --data-urlencode "activity_types[]=claude_chat_created" \
  --data-urlencode "created_at.gte=2026-04-01T00:00:00Z" \
  -H "x-api-key: $ANTHROPIC_COMPLIANCE_ACCESS_KEY" \
  -H "anthropic-version: 2026-10-21"
```

Each ticked box adds one more pair. If the form later adds `organization_ids[]`, such requests will not return activities that belong to an account.